**How to Add Tool Listing and Tool Calling to a Python MCP Client**

These steps follow the Claude Academy course "Introduction to Model Context Protocol". They assume a working Model Context Protocol (MCP) server in `mcp_server.py` and a custom client class in `mcp_client.py` whose `session()` method gives access to the MCP Python SDK's connection to the server. The class needs two essential functions.

**Step 1: write `list_tools()`.** This function fetches every tool that the server makes available. Call the session's built-in `list_tools()` method, then return the `tools` field of what comes back.

```python
async def list_tools(self) -> list[types.Tool]:
    result = await self.session().list_tools()
    return result.tools
```

**Step 2: write `call_tool()`.** This function runs one specific tool on the server. It takes the tool's name and a dict of input parameters, which Claude provides, hands both to the session, and returns the result.

```python
async def call_tool(
    self, tool_name: str, tool_input: dict
) -> types.CallToolResult | None:
    return await self.session().call_tool(tool_name, tool_input)
```

**Step 3: test the client by itself.** The bottom of the client file holds a simple test harness. Have it call `list_tools()` and print the result, then run the file directly:

```
uv run mcp_client.py
```

The command connects to the MCP server and prints the available tools. Expect to see the tool definitions, including each tool's description and input schema.